`onVideoCanvasSubscribeFail` is the delegate callback in which the Zoom plugin's Windows Video SDK example handles failed canvas subscriptions. Its parameters are a `ZoomVideoSDKSubscribeFailReason`, the affected `IZoomVideoSDKUser*` and a `void* handle`. The example logs the user name and reason, then switches on three reasons: an existing 1080p/720p subscription, an exceeded subscription limit and calls made too frequently.

```cpp
void onVideoCanvasSubscribeFail(ZoomVideoSDKSubscribeFailReason reason,
                                 IZoomVideoSDKUser* user, void* handle) override {
    std::wcout << L"Subscribe failed for: " << user->getUserName()
               << L" reason: " << reason << std::endl;

    switch (reason) {
        case ZoomVideoSDKSubscribeFailReason_HasSubscribe1080POr720P:
            std::cout << "Already have a 1080p/720p subscription" << std::endl;
            break;
        case ZoomVideoSDKSubscribeFailReason_HasSubscribeExceededLimit:
            std::cout << "Subscription limit exceeded" << std::endl;
            break;
        case ZoomVideoSDKSubscribeFailReason_TooFrequentCall:
            std::cout << "Calling too frequently - add Sleep(200)" << std::endl;
            break;
    }
}
```